# Design note: letting Claude Code commit and push from the Bash sandbox on Linux

**Context.** A developer on Linux wants Claude Code to commit and push with Bash sandboxing on, so that Claude's shell commands stay limited in what they write and reach. Commits are signed with an SSH key file, pushes go over SSH, and one repository tracks files in a folder that the sandbox hides by default.

**Authentication.** Relying on the SSH agent won't work by default, because the sandbox blocks the agent's socket. Sandboxed Git has to use a key file. Since Claude Code v2.1.341 and later hide most of `~/.ssh`, that file needs an entry in `sandbox.filesystem.allowRead` in `~/.claude/settings.json`.

**Signing.** A commit signed with an SSH key file fails in the sandbox with `No private key found`. The remedy is to add the private key file to the same `allowRead` list. With example key names, the setting looks like this:

```json
{
  "sandbox": {
    "filesystem": {
      "allowRead": ["~/.ssh/push_key", "~/.ssh/signing_key"]
    }
  }
}
```

**Trade-off.** An `allowRead` entry isn't scoped to Git. Once these files are listed, any command that runs in the sandbox can read both private keys.

**Hazard in the repository with hidden files.** On Linux and WSL2, tracked files that sit in a hidden folder appear to sandboxed `git` as deleted, and a sandboxed `git commit -a` can record those deletions in a commit. The developer therefore decides not to have Claude run `git commit -a` in that repository.